Continue the answer or lose the token: that is the choice once server tools have run on a Claude request that then gets refused with `fallback_has_prefill_claim` equal to `true`. Appending the refused `content` as a final assistant message lets the fallback model pick up from there without rerunning completed server tools. Discarding it makes the token unusable, and any retry that starts fresh may execute and charge for the same tools a second time. This rule is part of fallback credit, in beta on the Messages API.